**I assumed that any control missing from the Compliance API's Security posture results must be fine. Can I mark those as passing?**

No. The response of `GET /v1/compliance/organizations/{organization_id}/security_posture` covers most of an organization's controls, and the ones it leaves out are not named anywhere in it. Never count an omitted control as Passed.

You can detect some omissions by keeping the organization's earlier responses and comparing each control's `id`. In Python, with two parsed responses `earlier` and `latest`:

```python
missing = {c["id"] for c in earlier["controls"]} - {c["id"] for c in latest["controls"]}
```

That comparison reveals a control that was listed before and is absent now. It has a limit: a control that no response has ever listed will not turn up this way.